Luis freelances on four codebases from one laptop. He retypes the same personal preferences into Claude Code for each of them, and last week he committed those preferences into a client's repository, where they began affecting colleagues who never asked for them.

Two locations of CLAUDE.md, the guidance file Claude loads at launch, separate these concerns. The user CLAUDE.md holds personal preferences and follows Luis across every project on his machine. The project CLAUDE.md is shared with the team and checked into the repo, so it suits conventions everyone works by, such as "Put new API routes in src/api/handlers, one per file."

Luis moves his own preferences to the user file and leaves only team conventions in the project file. Claude loads both together at launch and they stack, so neither set is lost.